**Instructions should come before the question they apply to, so I'd insert my system-role reminder ahead of the user's message. Any reason not to?**

There are two reasons. On the Claude API, a mid-conversation system message (a `system`-role entry inside `messages`) has to follow a user turn. Appending it after the user's message also leaves every cached byte ahead of it untouched. `ModeAgent.turn`, the per-turn method in Anthropic's Python orchestration mode example, does it in this order:

```python
self.messages.append({"role": "user", "content": user_input})
self.messages.extend(self._due_system_messages())
```

`_due_system_messages()` returns whichever notices are owed on that turn: an exit notice, the full mode text on entry, or a periodic refresher. Check that your model and platform support mid-conversation system messages before relying on this pattern.